Halfway through connecting Asana to Claude Tag, an office manager named Greta sees a pre-selected box offering to include something extra. She normally clears optional boxes on principle. A friend who did the same setup at another company tells her he never saw such a box at all.

The extra is the Asana plugin from Anthropic's plugin marketplace, which lets Claude know how to call Asana's API. The Claude Tag Asana connector is meant to be paired with it. If the connect form offers to include the Asana plugin, as Greta's does, the box should be left selected. If the form makes no such offer, as happened to her friend, the admin adds the Asana plugin on the **Skills and plugins** tab of the Claude Tag admin settings. Greta keeps the box ticked and clicks **Connect** to save the connector.